A developer has bought a desktop transcription tool that summarizes interviews with Claude, and its settings screen has one empty box asking for a secret. The Claude Console mentions two kinds of key, and she isn't sure which belongs there.

The box needs a Developer API key. On Claude Platform, a Developer API key is a secret that you create in the Claude Console and send with each request to call Claude. It suits tools that need a key and servers where no identity provider is available. The other kind, an Admin API key, manages an organization.

A direct HTTP request carries the Developer API key like this:

```http
POST /v1/messages
Authorization: Bearer YOUR_API_KEY
anthropic-version: 2026-10-21
content-type: application/json
```

Claude Platform also offers authentication methods that use no key, so a project without such a constraint might not need one.